**The Claude Connectors Directory and its review labels**

The Connectors Directory is Claude's catalog of connectors. It includes connectors built by Anthropic as well as connectors built by third-party developers, and every entry indicates how much Anthropic has reviewed it. Claude uses three connector labels: Verified, Community and Custom. Verified and Community apply to connectors listed in the directory, while Custom describes a connector that a user added on their own. Reading the label before connecting tells a user what level of review stands behind that connector.